**MCP connector: purpose, beta header and retention terms**

In Claude Managed Agents, the MCP connector links an agent to Model Context Protocol (MCP) servers, which supply external tools, data sources and services over a standardized protocol. It is a beta feature, and its beta header is `managed-agents-2026-04-01`. Zero data retention (ZDR) is not available for it, with one exception: self-hosted Managed Agents under Legacy ZDR. Sessions are stateful resources, and their transcripts persist until you delete them.